# Postmortem: a cURL smoke test for Claude Platform on AWS broke after two changes

**Background.** In this illustrative case, a shell script called the Messages API on Claude Platform on AWS with cURL, signing each request with AWS SigV4. The team moved it from `us-west-2` to a new workspace in `us-east-2` and swapped long-term IAM user credentials for SSO.

**Cause 1: stale signing region.** The URL was updated to `aws-external-anthropic.us-east-2.api.aws`, but the signing flag still named the old region. The flag's format is `aws:amz:<region>:<service>`, its region has to equal the one in the URL, and its service is `aws-external-anthropic`:

```text
--aws-sigv4 "aws:amz:us-east-2:aws-external-anthropic"
```

A wrong region or wrong service name yields only a generic signature rejection, with nothing identifying the bad part.

**Cause 2: missing token header.** Long-term IAM user credentials are sent without `x-amz-security-token`. Temporary credentials (SSO, IAM roles, STS) require it, so the script had to add it. The SDK clients make this choice automatically from the credential source.

**Also updated.** The `anthropic-workspace-id` header now names the new workspace. Messages, Models, Files and Claude Managed Agents requests require it, and Admin API requests do not. Endpoint paths stayed as they were, since the platform shares them with the first-party Claude API and differs only in base URL, authentication and that header.

**Ruled out: PrivateLink.** The script runs in a VPC with an interface endpoint. The hostname `aws-external-anthropic.{region}.api.aws` is the service's private DNS name, a different string from the endpoint service name. With private DNS enabled on the endpoint, it resolves there inside the VPC, so the regular base URL was correct.